To check one planned practice against a privacy policy, a user of Anthropic's privacy-legal plugin (from the anthropics/claude-for-legal repository) passes a description of the plan as the argument:

```
/privacy-legal:policy-monitor "We want to start using behavioral data to personalize onboarding emails"
```

That form triggers direct query mode. To crawl previously saved work instead, the user leaves the argument off or supplies `--sweep`, and sweep mode runs. In both cases the skill being invoked is policy-monitor.